A technical writer named Luis converts plain documents to markdown several times a day, retyping the same paragraph of directions each time. He would like something closer to a shortcut.

A prompt on a Model Context Protocol (MCP) server, meaning a pre-built instruction template, can act as that shortcut. The Claude Academy course Introduction to Model Context Protocol builds this example with a prompt named `format`, used as a command:

1. The user types `/` to see the available commands.
2. They select `format` and give a document ID, as in `/format doc_id`.
3. Claude uses the pre-built prompt to read the document and reformat it.
4. The output is clean markdown with proper headers, lists and formatting.

With such a prompt on the server, Luis supplies only the command and the ID.